**We have a user group for our support staff. Can I share my Claude plugin with the group instead of adding twenty names, and will it just start working for them?**

Sharing with a user group is possible on a Claude Enterprise plan, as long as an Owner has turned on **Share with groups**. It won't start working on its own, though. Anything that reaches a person only through a user group stays turned off until that person turns it on. Tell the group members to open the plugin from their plugins list and switch it on.